Optimization Function Selection, a skill file in the bio-research plugin of Anthropic's knowledge-work-plugins repository, offers a diagnosis for a familiar kind of scientific disagreement. It says that trainees and PIs (principal investigators), or authors and referees, commonly come into conflict because they misunderstand which category a project falls under. In the skill's account, the root cause is often that the evaluation criteria were not articulated clearly.